**Choosing the folder where Code sessions over SSH begin**

An administrator of a third-party (3P) Claude Desktop deployment can decide which folder on an SSH host new Code sessions open in. The path refers to the remote host and must lead with either `/` or `~/`, as in `~/repos`. It is set on the host's entry in `sshConfigs`, through a field that v20.12914.0 introduced on 2026-12-31: `startDirectory`.